**Q: When I reopened an old conversation in Claude Code, a "Resume this conversation?" box showed a usage estimate. Is that my total so far for this window?**

No. The estimate in Claude Code's "Resume this conversation?" dialog covers only the saved conversation. It tells you what share of your 5-hour usage limit that conversation alone would use if you continue it. Whatever you've already spent against the limit isn't included, so the figure isn't a running total. If you've been working in other sessions during the same period, consider that earlier usage separately when you decide whether to select **Resume** or **Start a new conversation**.